Hannah produces a podcast and has a Python helper that queries her episode library through a Model Context Protocol (MCP) server. One tool returns sound clips. Her code silently discards anything that isn't text or a picture, so what reaches Claude gives no sign that a clip was found.

The Python "Build an MCP client" tutorial (MCP Python SDK 2.4.0 or higher) leaves a marker in that case. When it converts a tool result for the Messages API, content that the model cannot take, such as audio, turns into a placeholder text block naming the block's type. The content doesn't vanish, and the model knows something was there. Hannah adds it as the last branch, after those for text, supported images and text resources:

```python
else:
    content.append({"type": "text", "text": f"[unsupported result type: {block.type}]"})
```